**Four sentences for the worst-downtime asset**

Four sentences is the cap for what the morning-plant-pulse short Operations page says about its worst asset by month-to-date downtime. The actions are stated, and a single line of evidence backs them. If the asset has had no diagnosis since its last failure, the text opens with "Safety status: not assessed". If lockout advice is given, and only then, it closes with "Precaution, not a finding: …". In the Claude for Manufacturing plugin this entry is called the machine decision.